Java code that uploads a file to the Claude Files API and then references it from a message imports from two Anthropic SDK packages. The upload side uses `FileUploadParams` for the request and `FileMetadata` for the result, both under `com.anthropic.models.files`. The message side uses `DocumentBlockParam`, found under `com.anthropic.models.messages`. This layout goes with the non-beta Files API in Java SDK 2.56.0 or later.

```java
import com.anthropic.models.messages.DocumentBlockParam;
import com.anthropic.models.files.FileUploadParams;
import com.anthropic.models.files.FileMetadata;
```